Which credential a Claude API client ends up with, in Python SDK v2 or TypeScript SDK v1, depends first on the code. Pass one explicitly and it is the only one, since neither environment nor disk is searched for another. Pass none and the client takes the earliest match, starting at `ANTHROPIC_API_KEY`, then `ANTHROPIC_AUTH_TOKEN` (a single warning is logged if both exist), the `ANTHROPIC_PROFILE` profile, and the workload identity federation variables. The last fallback is the active profile on disk, which the `active_config` file names, or `default` otherwise. This sequence is the credential precedence.